InfoTrack, a Claude marketplace plugin for Australian legal, property and compliance searches, lists five contract review tools, all prefixed with `contract_review__`:

```
contract_review__create-contract-review
contract_review__get-contract-review-status
contract_review__get-contract-review-result
contract_review__get-contract-review-report-link
contract_review__get-contract-summary
```

One name starts with "create" and the other four start with "get". After the prefix, the words in these names are joined by hyphens rather than underscores.